**I thought prompt caching only ever saves money. Why would putting something in the cache on Claude Opus 4.8 cost more than regular input?**

Cache writes have their own rates, and on Claude Opus 4.8 both sit above the base input price of $5 per million tokens (MTok). A 5-minute cache write costs $6.25 / MTok. A 1-hour cache write costs $10 / MTok, twice the base rate, so the longer duration is the more expensive one.

For a 100,000-token prompt, that means $0.50 as plain input, $0.625 as a 5-minute write, or $1.00 as a 1-hour write. The discount appears on cache reads, which cost $0.50 / MTok on Claude Opus 4.8. Other models have their own read prices.